# How to prepare the create request that turns on async tools

In Claude Managed Agents (beta, header `managed-agents-2026-04-01`), async tools let the agent keep working while its tool calls run. You choose the setting when you create a session and can't change it afterward, so finish these steps first.

1. **Update the code that serves calls.** If you use `EnvironmentWorker` or the session tool runner, move to the latest version before you use async tools. For how many calls run at the same time, look at their `max_concurrent_calls` option (TypeScript: `maxConcurrentCalls`; Go: `MaxConcurrentCalls`).
2. **Review any client that predates async tools.** Check what it assumes about idle events, webhooks, event order, tool results, `requires_action`, failed turns and reconnecting. Each of those assumptions may fail once the setting is on.
3. **Allow for larger requests.** The agent uses two server-provided tools, one for starting scripts and one for waiting, and their definitions add to the input tokens of every model request.
4. **Decide on a session budget now.** It goes in the same request, because you can't add one later. The amount is in cents, so "500" is $5. The server checks the budget before each model request and when a script makes a call. Open work can continue at the cap, so the session's list cost can end up above the budget.
5. **Create the session.** The agent's model must support async tools. This Python example sets no budget:

```python
session = client.beta.sessions.create(
    agent=agent.id,
    environment_id=environment.id,
    async_tools={"type": "enabled"},
)
print(session.id, session.async_tools.type)  # sesn_01... enabled
```

The parameter is `asyncTools` in Java and PHP, and `AsyncTools` in C# and Go.